# Help desk runbook: "Claude never reminded me" in Claude Desktop on 3P

In Claude Desktop on third-party (3P) 20.12914.0 or later, Claude can set a reminder in a task in the Claude tab, and the app sends it into that task at the set time. Work through these questions when a user reports that a reminder didn't arrive or that Claude can't set one.

**Was the app open at the due time?** If it was closed, the reminder isn't lost. Claude Desktop sends it when the app next opens.

**Has the user written in the task recently?** There is a cap on unanswered reminders. After 100 in a row with no user message, Claude can't add another reminder in that task.

**Did an administrator change `scheduledTasksEnabled`?** The key controls whether scheduled tasks, the prompts that users save with a schedule, are available in the Claude and Code tabs. It governs reminders as well. At `false`, Claude is unable to set reminders, and any that were already waiting are not sent.

**Is the user also missing scheduled runs and unable to find the keep-awake setting?** A scheduled task that runs locally needs an awake device, and **Keep computer awake** under **Settings > Desktop app** stops idle sleep while the app is open. Check `keepAwakeEnabled` in the organization's configuration. It can allow keep-awake, and it can block the feature, which also hides its toggles.

**Does the case need a support request?** If scheduled tasks are part of the problem, refer to the diagnostic report, which has a **Scheduled tasks** section.